# Pull request: append state changes instead of rebuilding the Claude request

**Scope.** Python kiosk assistant, Claude Messages API, `claude-opus-5-6`.

**Problem.** When the kiosk enters its closing mode, we rewrote the top-level `system` string and filtered `get_weather` out of `tools`. Both sit at the front of the prompt, so the prompt cache, which reuses an unchanged prefix, was invalidated.

**Change 1: the instruction.** Closing mode now appends a mid-conversation system message after the latest user turn:

```python
messages.append({
    "role": "system",
    "content": [{"type": "text", "text": "The venue is closing. Keep replies short."}],
})
```

The prefix stays the same, so the following request is still served from cache, and `claude-opus-5-6` receives the text as a system instruction rather than as something the user typed.

**Change 2: the tool.** A separate code path withdraws the weather tool by reference. This is a mid-conversation tool change, which is in beta, hence the beta client and header:

```python
messages.append({
    "role": "system",
    "content": [{
        "type": "tool_removal",
        "tool": {"type": "tool_reference", "name": "get_weather"},
    }],
})

response = client.beta.messages.create(
    model="claude-opus-5-6",
    max_tokens=1024,
    betas=["inline-tools-2026-09-15"],
    tools=tools,
    messages=messages,
)
```

Here `client` is `anthropic.Anthropic()`, and `tools` is the original list, which still declares `get_weather`. Earlier turns go out byte-identical. The tool-change message must obey the usual placement rules and can't directly follow a paused turn.

**Reviewer question: does this create server-side state?** It doesn't. Mid-conversation system messages are a request-shape capability on the standard inference path, with nothing stored server-side after the response. They are eligible for zero data retention (ZDR), though restrictions apply to Covered Models.